# Worked example: a Managed Agents session with async tools reaches its budget

A team creates a Claude Managed Agents session with async tools enabled and sets a `budget` in the same create request, the only time one can be added. The agent starts several scripts, each making tool calls that stay open while it does other things.

**Before the cap.** Runtime is charged whenever the status is `running`, including stretches when the agent only waits for a script or for a call the server runs. At one point, the sole open item is a call awaiting the team's approval. The session goes idle, and that wait costs no runtime.

**At the cap.** Later the session hits its budget in this state:

| Work | What happens |
|---|---|
| A new call | It doesn't run. |
| Script A, with a call in progress | The script and its open call can continue. |
| Script B, with a call awaiting approval | The call still runs if the team allows it. |
| Script C, calling again after its first budget error | The server ends the script. |
| Script D, paused for the agent's unread output | The server ends the script. |
| A thread running only MCP Tasks | The server cancels them and ends their scripts. |

Because A and B can carry on, the list cost can finish above the cap. An engineer who sends a `user.message` at this point receives a 400.

**Saving script D.** Suppose D shares a thread with B, and B's waiting call is that thread's only open call. To keep D, the budget has to be raised or removed before any open call on the thread gets a result. The team therefore changes the budget first and answers B's approval second.